**I thought the Ruby MCP client refuses to start without an Anthropic API key, but it connected to my server before complaining. Is that a bug?**

That order is how the code is written. The entry point of the Ruby client in the Model Context Protocol (MCP) "Build an MCP client" tutorial (docs version 2026-07-28) connects to the server first and validates `ANTHROPIC_API_KEY` only afterwards. The server script path comes from `ARGV[0]`. With no argument, the script prints "Usage: ruby client.rb <path_to_server_script>" and exits with status 1.

```ruby
client.connect_to_server(ARGV[0])

api_key = ENV["ANTHROPIC_API_KEY"]
if api_key.nil? || api_key.empty?
  puts <<~MESSAGE
    No ANTHROPIC_API_KEY found. To query these tools with Claude, set your API key:
      export ANTHROPIC_API_KEY=your-api-key-here
  MESSAGE
  exit
end
```

A nil or empty key therefore ends the program after the connection step, before the chat with Claude begins.